**Smart defaults template**

The "Smart Defaults" template in the marketplace guide of plugin-dev's command-development skill gives a distributed Claude Code slash command sensible starting values through shell default expansion, the `${NAME:-value}` form. Format defaults to json, output to stdout and verbose to false. Users of the template override them with arguments or through the YAML frontmatter of `.claude/plugin-name.local.md`.

```markdown
Configuration:
- Format: ${FORMAT:-json}  # Defaults to json
- Output: ${OUTPUT:-stdout}  # Defaults to stdout
- Verbose: ${VERBOSE:-false}  # Defaults to false

Override with arguments:
  /command --format yaml --output file.txt --verbose
```